**Migrating when the project has no eval**

A team may lack any eval, test suite or outcome check for its Claude calls and still need to stop invalidating earlier reasoning on a model such as Claude Fable 5.2. Work can proceed, with the missing eval reported clearly. Counting the `thinking` blocks dropped because they no longer match their conversation is a measurement in its own right, and removing an edit to already-sent history is always a safe proposal. Safety fixes in a preserved-thinking migration are never held back for an eval.